**The `drop_block`/`error` field is a per-request opt-in**

The request field that takes `drop_block` or `error` opts a Claude API request into enforcement of the preserved-thinking check, which validates thinking blocks against earlier history on models such as Claude Fable 5.1. It works one request at a time, so replayed test requests can be enforced with the rest of production untouched. The same property creates a hazard. Copying the field into production code enforces every request that carries it, and every conversation that breaks today starts losing reasoning or failing at once. Land the fixes for history edits first.